To see how much each member of an Anthropic organization is allowed to spend in a period and how much they have spent so far, a Terraform configuration can read a report whose rows pair an effective limit with period-to-date spend. Those rows fill the read-only `items` list of the data source `anthropic_beta_effective_spend_limits`. It ships with the Anthropic Terraform provider (`anthropics/anthropic`), which is beta pre-release software, so configurations that use it may need updating if breaking changes are made.

```hcl
output "limits" {
  value = data.anthropic_beta_effective_spend_limits.report.items
}

data "anthropic_beta_effective_spend_limits" "report" {}
```